`zoom` is a member tool of Claude's `computer_toolset_20260801` computer use toolset, enabled by default, and it accounts for about 410 input tokens of the toolset's definition overhead. With default members, that overhead is about 4,590 input tokens on Claude Sonnet 5 and about 4,520 on the other supported models. Disabling `zoom` through `configs` removes those 410 or so tokens:

```json
{
  "type": "computer_toolset_20260801",
  "configs": {
    "zoom": { "enabled": false }
  }
}
```